An IT administrator looks after the connections between her company's privacy platform and its other software. She asks whether anything in Claude's add-on for that platform deals with those connections, including their errors.

The DataGrail plugin, listed in the Claude marketplace, has six tools with "integration" in their names:

- `fetch_configured_integration_catalog`
- `fetch_integration_catalog`
- `fetch_integration_errors`
- `fetch_available_integrations`
- `fetch_my_integrations`
- `fetch_privacy_request_integration_stats`

All six begin with `fetch_`. The one whose name matches her question about errors is `fetch_integration_errors`. Two of the names are easy to confuse, since `fetch_configured_integration_catalog` differs from `fetch_integration_catalog` only by the word "configured", so she copies each exactly into her notes. These six belong to the 24 tools on DataGrail's listing, and she gets the plugin through the "Add to Claude" link on that page.